Global instructions and projects are the two features that the Claude Academy course "Introduction to Claude Cowork" presents as ways to give Claude Cowork standing context. The course treats them together in one lesson, "Standing context: Global instructions and projects". That lesson belongs to the part called "Make Claude Cowork yours", where it follows the lesson "Get better results faster".